`memory_path_conflict_error` is what `memories.create` produces in Claude Managed Agents (beta) when the requested `path` already holds a memory, meaning a text document in a memory store. The response status is HTTP `409`, and the existing document is not overwritten. The error carries `conflicting_memory_id`, which identifies the memory occupying that path. The SDK method `memories.create` corresponds to this endpoint, CreateMemory:

```
POST /v1/memory_stores/{memory_store_id}/memories
```